Two questions about Access Transparency events on Claude Platform call for different tools in the beta transparency log. "Is this event I received really at its stated position under this signed checkpoint?" is answered by an inclusion proof. "What are all the events committed for my organization?" is not, since proofs for served events cannot show that the Activity Feed omitted nothing from the log. The second question is answered by reading entry bundles, where every leaf (log entry) is available directly.